Consider a Java application with two jobs for Claude's Message Batches API, the asynchronous way to run many Messages API requests. A nightly classification job uses no beta features, so it submits through `client.messages().batches()`. A second job wants the 300,000 `max_tokens` cap from the `output-300k-2026-03-24` beta, available on supported models but not on Claude Opus 5.6 or Claude Sonnet 5.6. Needing a beta feature is what sends that second job through the other path, `client.beta().messages().batches()`.